A gardener often wants to talk a question through out loud or photograph a spotted leaf, but hunting for the Claude app among pages of iPhone icons slows her down. She wants those actions one tap away.

The Claude widget in Claude for iOS gives quick access to chat and voice features directly from the Home Screen or Today View. It has three buttons. The chat button starts a new conversation with Claude. The microphone button instantly opens the app in dictation mode, so she can start speaking to Claude right away. The camera button takes a photo and shares it with Claude for analysis, which suits the spotted leaf.

The widget is available on iOS 18 and above. Interactions started through it count toward her Claude usage limit.